Code ported from Claude Opus 4.7 or 4.8 to Claude Opus 5 can no longer rely on an absent `Thinking` property to avoid thinking. On the older two models the omission meant none; on Opus 5 it runs adaptive thinking, equivalent to `ThinkingConfigAdaptive`. Turning thinking off on Opus 5 has to be explicit, and it works only while effort is `high` or below, because `xhigh` and `max` produce a 400. The Anthropic C# SDK class for that explicit switch is `ThinkingConfigDisabled`.